A financial sponsor may want a target as a new platform in the sector, as a bolt-on for a company it already owns, or as an earlier-stage or high-growth investment. The first case is screened by fund size, sector focus and deal size range. For the second, the specific portfolio company and the synergy rationale are identified. The third calls for noting a minority versus majority preference. These cases are platform investors, add-on buyers and growth equity, the three financial buyer types in the buyer-list skill of the anthropics/financial-services Investment Banking plugin.